Every end customer tied to a given bucket and key can be cut off from the EFS-covered models if that storage stays out of reach too long. This applies to platforms serving Claude through Amazon Bedrock with Enterprise Frontier Safeguards (EFS), which retains prompts and responses in customer-controlled storage. Either component counts: an unavailable key carries the same risk as an unavailable bucket. The deadline for restoring access is 24 hours.